**Team style guide: rules for tool configuration in our Claude API code**

These conventions apply to pull requests that change the `tools` array of a Messages API request. Two features are covered: the MCP connector, a beta that lets Claude call tools on a remote MCP server, and `input_examples`, a field that holds sample inputs for a tool.

**Rule 1. Server names stay short and plain.** Use ASCII letters, digits, hyphens and underscores only, as in `example-mcp` or `billing_v2`. Reason: other names can cause a 400 on Claude Opus 5.6 and Claude Sonnet 5.6.

**Rule 2. A server and its toolset are added in the same change.** Whoever adds a connection to `mcp_servers` also adds an `mcp_toolset` entry to `tools`, with `mcp_server_name` equal to that connection's `name`. Reason: the connector requires both parameters together, each server must be referenced by exactly one toolset, and a missing toolset is rejected as a validation error. Two toolsets aimed at one server also violate the one-toolset requirement.

**Rule 3. Go code uses the current typed constant.** Write `anthropic.AnthropicBetaMCPClient2025_11_20` for the `mcp-client-2025-11-20` flag. Reason: the Go SDK's older `...2025_04_04` constant is deprecated.

**Rule 4. Every sample input is validated by us.** Check each entry of `input_examples` against the tool's `input_schema` before merging. Reason: the API returns a 400 for an invalid sample in most cases but not all, and a schema that uses `pattern` is one case where it may not check. A successful response therefore does not prove that the samples are valid.